A file that was uploaded to the container is represented in the `content` array of a Claude API beta Messages response by a block that names the file through a `file_id` string. Code that walks through the response's content blocks to collect those file IDs can recognize this block by checking for the type value `container_upload`.